**Typesetting is half done when the conversation fills up**

A textbook publisher's assistant starts a long typesetting job as an async tool inside a Claude message thread (beta header `message-threads-2026-08-12`). Threshold compaction (`compact-2026-01-12`) then stops at the token trigger with a `compaction` block, while the job's latest `tool_result` still says `status: "running"`. Normally the app would open a new thread from the summary.

Skip that step. A thread started from the block keeps no record of running calls and can't accept their later results, even if the call's turns are added after the block.

Send the full conversation without `thread`, still including the `compact_20260112` edit. Order matters: the earlier messages come first and the block follows them. Carry on this way until a later `compaction` block has a summary and no call is running at it, then create the new thread from that block.